**What makes a Claude Code session productive**

Whether a Claude Code session feels productive or frustrating often depends on the context Claude has about the project. A good first batch of context covers three things: the stack, your preferences and the commands you run. More can be added over time as work continues. The place to write all of this down is the CLAUDE.md file, Claude Code's persistent memory for the project.